# Code review: a CI script that adds an MCP server to Claude Code

The pull request adds a remote Model Context Protocol (MCP) server to Claude Code on a build machine, using an OAuth app that the team registered with the server:

```bash
claude mcp add --transport http \
  --client-id your-client-id --client-secret --callback-port 8080 \
  my-server https://mcp.example.com/mcp

MCP_CLIENT_SECRET=your-secret claude mcp login my-server
```

**Comment 1, first command.** The flags are the right ones for an HTTP server; they apply only to HTTP and SSE transports. `--client-id` passes the app's client ID. The trouble is `--client-secret`, which prompts for the secret with masked input, and nobody is present in CI to type it. Setting `MCP_CLIENT_SECRET` on this command skips the prompt:

```bash
MCP_CLIENT_SECRET=your-secret claude mcp add --transport http \
  --client-id your-client-id --client-secret --callback-port 8080 \
  my-server https://mcp.example.com/mcp
```

**Comment 2, second command.** The variable has no effect on that line. Claude Code accepts a client secret only while the server is being added. Authenticating with `claude mcp login` or from `/mcp` uses the stored secret, never prompts for one, and doesn't read `MCP_CLIENT_SECRET`.

**Comment 3, on the author's question about the config file.** The secret is not written to the config. Claude Code stores it securely in the system keychain on macOS or in a credentials file.

**Comment 4, rotation.** When the secret changes, run `claude mcp remove my-server`, then add the server again with `--client-secret` and the same `--scope` as before.